**Telling a tool request from a finished answer**

Six requests to call `get_custom_budget`, a mock tool that checks whether an employee has a custom travel budget, appeared with a short text block in the second-to-last Claude API response of an expense agent running `claude-sonnet-4-6`. That message, still asking for tool calls, was marked with stop reason `tool_use`. The next one requested no tools and delivered the written analysis as its only block, and its stop reason was `end_turn`. Both came from the Python baseline with regular tool calling in the Claude Cookbook's Programmatic Tool Calling guide, published November 24, 2025.